To let Claude finish a job that was cut short while using server-executed tools (tools Anthropic runs, such as `web_search` or `code_execution`), an application sends the conversation to the Claude API again and keeps the interrupted response in it. Including that response allows the model to pick up at the point where it stopped. This is the continuation step for any response that arrives with `stop_reason: "pause_turn"`, which the API returns when the server-side loop hits its iteration cap.